An industry analyst is filling in a spreadsheet of companies that have built customer service tools on Anthropic's models. For each entry he needs the industry, the size of the company, the region, the Anthropic product involved and any partner. He has reached the row for the AI assistant that Amazon Connect offers to support teams.

That assistant is Amazon Q in Connect, and Anthropic's case study on it supplies every cell. The industry is listed as Software, the company size as Large and the location as North America. The product is Claude Platform, and the partner is AWS. For his notes column, the analyst can add that Amazon Q in Connect uses Claude to serve both customer service agents and the end-customers who contact a business.